**Quick check on the integration-management skill: only the consents listed in the purchase agreement get a PA deadline, and the nice-to-have ones don't?**

That's right. The tracker used by this skill, from the corporate-legal plugin in Anthropic's anthropics/claude-for-legal repository, holds two separate lists, `required_consents` and `desired_consents`. An entry is set to `required_consent: true` when it is named in the Required Consents schedule of the purchase agreement (PA), and the `pa_deadline` field applies only to those entries. Each consent's status is one of six values: `not_started`, `outreach_sent`, `in_negotiation`, `obtained`, `waived` or `refused`.

```yaml
  required_consent: true        # true = named in PA Required Consents schedule
  pa_deadline: "[YYYY-MM-DD]"   # only for required_consent: true
  status: "[not_started / outreach_sent / in_negotiation / obtained / waived / refused]"
```